Having fallback handled on the server rather than in client code is confirmed only on the Claude API, through the beta `fallbacks` setting. Beta `server-side-fallback-2026-06-01` covers just the array form of `fallbacks`, whereas `server-side-fallback-2026-07-01` covers both the array and the value `"default"`. Applications on Claude Platform on AWS should use the SDK middleware, since server-side support is unverified there. Microsoft Foundry, Vertex AI and Amazon Bedrock lack server-side `fallbacks` altogether.